**Worked example: an inventory of Anthropic Workspaces in Terraform**

A team wants one listing of the Workspaces in its Anthropic organization, with archived Workspaces and the default Workspace included. The Anthropic Terraform provider, which is in public beta, offers the `anthropic_workspaces` data source for this. All of its arguments are optional.

```hcl
terraform {
  required_providers {
    anthropic = {
      source = "anthropics/anthropic"
    }
  }
}

data "anthropic_workspaces" "inventory" {
  include_archived = true
  include_default  = true
}

output "workspace_names" {
  value = [for w in data.anthropic_workspaces.inventory.items : w.name]
}
```

Setting `include_archived` to true brings archived Workspaces into the response, and `include_default` does the same for the organization's default Workspace. The block omits `max_items`, so all items are fetched. A value of 0 would behave the same way, and a value of 20 would fetch no more than 20.

The read-only `items` list holds one entry per Workspace. Each entry carries ten read-only attributes: `archived_at`, `compartment_id`, `created_at`, `data_residency`, `display_color`, `external_key_id`, `id`, `name`, `tags` and `user_profile_id`. The output above reads only `name`.

Several other attributes suit an inventory. To tell archived Workspaces from the rest, the team checks `archived_at`, an RFC 3339 datetime string that is `null` when the Workspace is not archived. `created_at` uses the same RFC 3339 format for the creation time. `display_color` gives the hex color code that represents the Workspace in the Anthropic Console. `tags` is a Map of String holding user-defined key-value pairs, and its keys may not begin with `anthropic`.